# Before you delete a KMS key: questions about organization webhooks

These answers cover organization webhooks on the Claude API, a beta feature managed through the Admin API under `/v1/organizations/webhooks`. They matter when you plan to disable or delete a customer-managed encryption key in your key management service (KMS).

**Why would a workspace's key affect organization-wide endpoints?**
Anthropic keeps the organization's webhook endpoints in its default workspace. When a customer-managed key covers that workspace, Anthropic uses it on three values of each endpoint: the signing secret, `name`, and `description`. Other fields, `url` among them, are not encrypted with your key.

**When does an endpoint start to rely on the key?**
It relies on the key as soon as the key has encrypted any one of those values. From then on, whenever Anthropic is unable to use the key, the deliveries and requests that need it fail, and a failed request usually comes back as a `500` error.

**Is a temporary loss of the key recoverable?**
The endpoints recover, but the events do not. Anthropic leaves the endpoints enabled and starts delivering again once the key is usable. Events it couldn't deliver in the meantime are dropped and are not resent. Catch up afterward: confirm that each endpoint's `state` is `enabled`, then check the resources behind the event groups you use.

**What changes if the key is deleted from the KMS?**
The same failures become permanent. Deliveries to dependent endpoints never resume, and the failing requests keep failing.

**Could we just register replacement endpoints after the deletion?**
No. After you delete the key in your KMS, you can't create another organization webhook endpoint.